**How do I make Cowork show me its approach before it starts?**

Ask for it in the prompt. In Claude Cowork, you tell Claude to share its plan and wait for your OK. For a task such as comparing revenue from your board decks with GDP and inflation data from the web, you could end the request with a line like this:

```text
Share your plan first and wait for my OK before you begin.
```

Without that request, Claude may still ask clarifying questions about focus or output structure, and it lists its steps and marks each one done as it works. The explicit instruction is what gives you a review of the approach first.